Tenfold growth in the test count across Anthropic's codebase, on top of faster code writing and faster review of pull requests (PRs), drove continuous integration (CI) jobs up 25x in six months while engineering headcount rose only nominally. The multipliers do not combine simply, because Anthropic does not run each test against each PR. This explanation is Sachin Malhotra's, from his September 14, 2026 article on how Anthropic scaled its test impact analysis service.